**Identifying, naming and switching on a listener**

Before an event-driven listener script in the email-agent demo (Anthropic's claude-agent-sdk-demos repository) is complete, it must declare four things: a unique identifier in `id`, a name people can read in `name`, whether it is active in the boolean `enabled`, and which `EventType` it listens for in `event`. Explaining what it does in `description` is the only part that can be omitted.

```typescript
export const config: ListenerConfig = {
  id: "urgent_watcher",
  name: "Urgent Email Watcher",
  enabled: true,
  event: "email_received"
};
```

The TypeScript interface that gathers these fields is `ListenerConfig`.